Base44 saw its user base expand sevenfold in a single quarter, from June to September 2025, according to Anthropic's customer case study on the company. The same case study reported that more than 1,000 new paying subscribers were joining daily. Base44 is a platform that uses Claude, among other models, to turn natural language descriptions into working applications for non-technical builders.